**An unfamiliar `workspace_id` in Claude Console usage data**

A row from the beta Usage and Cost Analytics API may carry a `workspace_id` that is missing from your list of workspaces. It can be the organization's default workspace, which a plain workspace listing omits. To check, send the ID to Get Workspace and look for `"name": "Default"` in the result. To have the default workspace appear in listings, call List Workspaces with `include_default=true`.